**Parsing OAuth revocation causes without breaking on gaps or new values**

Code that reads OAuth connection revocations from the Claude API compliance feed (`GET /v1/compliance/activities`) has to cope with records that state no cause. None is given on older records, on revocations by the app itself, on system-actor revocations for an unlisted cause, or on direct revocations by a person, where `actor` identifies who did it. An unfamiliar value should be handled as just another cause, because the set can grow. You will never see `unspecified` recorded, although the schema includes it. All of this concerns the `reason` field of `platform_oauth_connection_revoked`.